**Does "inspect the environment" matter if my agent only edits code?**

*I've heard about screenshots for Claude's computer use, but my agent has no GUI. It just modifies source files. Can I ignore all that?*

No, the same principle carries over to file operations, where it is known as "reading before writing." Environment inspection means letting Claude observe its surroundings, and for a coding agent those surroundings include the files. Before Claude modifies code, it needs to understand what currently exists in the file, so it has to read the file first. The step may sound obvious, yet it is critical, and many developers overlook it when building agents. Make sure your agent reads a file before it changes that file.